A general counsel has a few minutes between meetings and a report listing where her company's privacy policy trails its practice. She wants to know what to do next, but she does not want the choice made for her. The `policy-monitor` skill in the privacy-legal plugin (Anthropic's claude-for-legal repository) instructs Claude to close with a next-steps decision tree, following the `## Outputs` section of the plugin's CLAUDE.md configuration file. The tree has five default branches: draft the X, escalate, get more facts, watch and wait, and something else. Those defaults are "a starting point, not a lock-in," and Claude is told to customize the options to whatever the skill just produced. The division of labor is stated directly: "The tree is the output; the lawyer picks." She reads the branches and chooses one herself.